Code that grabs the first content block of a Claude Sonnet 5.5 response and treats it as the answer can break. Read Claude API responses by block type instead, because something other than text may lead in either thinking mode. Requests using `between_tools` (no up-front thinking) may open with a progress update, and requests using adaptive thinking may open with a block whose content is empty under the default `display: "omitted"`. In both cases that leading block is of type `thinking`.